**Q: A colleague told me Anthropic's prompt generator is itself driven by one long prompt, and that Anthropic published it. True?**

Your colleague is right on both points. Anthropic's May 20, 2024 announcement said the Console prompt generator is based on a long prompt, and it made the full prompt viewable in a Colab notebook. Anthropic described three features of that prompt. It contains numerous examples of task descriptions and prompt templates, which show Claude how to get from a description to a template. It encourages Claude to plan the template's structure before writing it, leaving time to collect its thoughts. It also has a strong "spine" of XML tags that mark the beginning and end of each section for legibility.